A Zoom app that needs to see who took part in a meeting, or pull a meeting's polls, Q&A, survey, details or activities, calls report APIs that share one classic OAuth scope. The history list of meetings and webinars and the general meeting reports sit under it too. That scope is `report:read:admin`, labelled "View report data" in `classic-scopes.md`, a reference file of the oauth skill in the Zoom plugin for Claude (anthropics/knowledge-work-plugins).